**Talent as a constraint on AI implementation: the reasoning behind Claude Frontier Academy**

Anthropic created Claude Frontier Academy on the premise that talent is one of the most pressing issues in AI implementation. In its view, "A small team of high-agency people with the right skills and access to Claude can transform an entire company." The difficult part, Anthropic says, is building that depth of talent: engineers with the highest level of AI fluency, able to carry Claude from an idea to a system running in production.

Anthropic also holds that the engineers who drive the most value work in a common way. They begin by choosing the problems worth solving. They build on the systems and data the company already has, and they get the work through security review. They change how the teams around them operate. Then they teach others, so that the skills spread through the company.

The Academy is Anthropic's response to this shortage of depth. Organizations nominate their strongest people, who then build deep, hands-on skills with Claude. Anthropic says the program draws on its own work deploying Claude inside the world's largest enterprises and the professional services organizations that serve them. Participants are trained the way Anthropic's engineers learn, and to the standard of those engineers, so that they can lead the hardest Claude work and pass the skills on across their own organizations.